**Q: Enterprise Frontier Safeguards on Bedrock, customer owns the bucket. `aws:SourceAccount` should be the customer's account ID since it's their bucket?**

No. Use the platform's AWS account ID. For Enterprise Frontier Safeguards (EFS) on Amazon Bedrock, `aws:SourceAccount` is set to the account ID of the platform, meaning the company that serves Claude to the end customer, and never to the end customer's ID.

The setting appears in two places, and both need the platform's ID:

- the S3 bucket policy
- the KMS key policy

The rule is the same whichever party holds the bucket and key. When your customer is the one writing these policies, send them your platform's AWS account ID so that they can enter it in both.